A fresh workspace is the route for organizations that hold a Legacy Zero Data Retention (ZDR) arrangement on Claude Models on Google Cloud (Anthropic managed). Converting a workspace that's already on **Legacy ZDR** doesn't work, because the Claude Console blocks the selection there. The choice has to be made during workspace creation, by picking the card named **Enterprise Frontier Safeguards**, which corresponds to the beta feature of the same name.